**Q: I'm new to all this and mostly need explanations and setup help. My guess is that the `microsoft-docs` skill is the part of Claude's Microsoft Docs plugin meant for that kind of thing. Did I get it right?**

You did. Of the three skills in the Microsoft Docs plugin, `microsoft-docs` is the one that guides documentation lookups. It covers four kinds of material: concepts, tutorials, configuration and best practices. Explanations fall under concepts and setup help under configuration, so it matches what you describe. The lookups draw on official Microsoft documentation at learn.microsoft.com, which the plugin connects Claude to.